**Breaking out cost and tokens across a date range**

Cost in USD across a date range, broken out by dimension, is what the Claude API returns from `GET /v1/organizations/analytics/cost`. The matching view for tokens, also spanning a date range and split by dimension, comes from `GET /v1/organizations/analytics/usage`. Among the beta Organization endpoints, the cost call is named Get Cost By Dimension and the token call is named Get Token Usage By Dimension.